Perfect access controls still leave a risk open: once an AI agent is compromised, the permissions it legitimately holds can be turned against adjacent systems. Containing that damage takes isolation, which blocks lateral movement from one agent to another and restricts what a compromised agent is able to reach, keeping the blast radius contained. Anthropic covers these mechanisms under the heading resource boundaries in its guide "Zero Trust for AI agents".